# Code review: three MCP server entries for Claude Code

A pull request adds three MCP (Model Context Protocol) server entries to a project's `.mcp.json`, one of the places where Claude Code reads server configuration as JSON. Each snippet shows only the fields under discussion.

## Entry `notion`: approved

```json
{ "type": "streamable-http", "url": "https://mcp.notion.com/mcp" }
```

One reviewer wanted this changed to `http`. No edit is needed, because Claude Code treats `streamable-http` as an alias for `http` in the `type` field. The MCP specification calls the transport `streamable-http`, so a configuration copied from a server's documentation works unmodified. The alias is equally valid in `~/.claude.json` and with `claude mcp add-json`.

## Entry `secure-api`: change requested

```json
{ "url": "https://api.example.com/mcp" }
```

The `type` is missing. Claude Code reads an untyped entry as a stdio server, so a `url` without a `type` is a configuration error. The server is skipped with this report:

```
MCP server "<name>" has a "url" but no "type"; add "type": "http" (or "sse" / "ws") to this entry
```

For this HTTP endpoint the corrected entry is:

```json
{ "type": "http", "url": "https://api.example.com/mcp" }
```

## Entry `helpers`: remove

```json
{ "type": "sdk" }
```

The `sdk` type denotes an in-process server, and registering one is reserved for an SDK host application, such as an Agent SDK application or the desktop app. Declared in `.mcp.json`, `~/.claude.json`, or settings, the entry never loads, and Claude Code reports:

```
Skipped — MCP server "<name>" declares type "sdk", which only an SDK host application can register
```